**`Mail.Send` in the Claude for Government Microsoft 365 connector**

`Mail.Send` is a Microsoft Graph write permission that an administrator can select under **Access** on the **Microsoft 365** card of the Config page. It lets Claude, working in Claude Desktop, send mail, send drafts and forward mail on the signed-in member's behalf. Two of those actions depend on a second permission: forwarding and sending drafts run pre-send checks that use a mail read permission. Any one of `Mail.Read`, `Mail.Read.Shared` or `Mail.ReadWrite` satisfies that need. Like every selected permission, `Mail.Send` must also be added and approved on the Entra app registration.